A developer at a language school is writing typed models for the payloads that her Claude review service receives, and the generator wants closed lists of allowed values. Closed lists would break as the protocol grows.

Her service is an AI security server for Inference hooks, available only to Claude Enterprise organizations. It has to ignore:

- keys in `metadata` that it doesn't know
- new values of `source.application`
- content blocks and labels whose `type` is unrecognized
- new values of `actor.type`
- messages with a `role` besides `user` or `assistant`, which a later revision may add

`actor` deserves a careful model. It is a union discriminated on `type`, and only `"user"` is sent today. A future kind of actor promises nothing beyond `type`, and the same goes for an unrecognized label. Her code should check `type` before reading other fields and still return a verdict.